`instagram-audience-growth` is one of the nine read-only skills in Instagram Insights – Automations.app, a plugin in the Claude marketplace for analyzing professional Instagram accounts. Its listing says the skill reports three things: follower growth, audience activity and actionable cohort trends. The reports are drawn from authorized Instagram Insights, the account's analytics data.